`actor.service` values should not be what a Security posture detection rule relies on to recognize automatic changes. New values can appear in the fields of Compliance API Activity Feed activities, and a rule that lists service values can stop working when they do. Use `actor.type` in your security information and event management (SIEM) queries instead, as Anthropic's sample rules do when they leave out automatic changes:

```sql
AND actor.type != "system_actor"
```